The Attentive MCP server, which links an Attentive account to Claude and other AI assistants, lets marketers build, launch and analyze messaging programs by describing what they want in plain language, according to its Claude marketplace listing. The listing attaches a condition to this: the channels and features that are available depend on the user's Attentive account and on the capabilities enabled for it.